**The ultrareview confirmation dialog**

Ultrareview, the research preview cloud code review in Claude Code, shows a confirmation dialog before it launches in an interactive terminal session. The dialog displays the review scope along with your remaining free runs or the estimated cost. For a branch review, the scope includes the file count and line count. Once you confirm, the review started by `/code-review ultra` continues in the background while you keep using your session.